Claude's approval page is the screen that users see when they approve a sign-in through Sign in with Claude, a beta service. It also provides the first check when you test an OAuth app. Sign in as one of the app's test users and confirm that the page displays your app's name. Then inspect the token response, which should hold an `id_token`. Those two results are what a test sign-in is expected to produce.